**Handing a Desktop session over to the cloud**

Partway through work in the Claude Desktop Code tab, you may want it to carry on in a cloud session, which keeps running after the app closes. The conversation travels as a summary. Read the confirmation dialog, because it answers two questions: whether the files come along, and whether the session you are leaving gets archived when the new one is ready. SSH and WSL sessions are excluded. For others, open **⋯** beside the title or on the sidebar row and choose **Continue in cloud**.